One helper function, `reply(call_id, value)`, answers everything in a marina's berth-booking assistant: the harbourmaster's yes or no, and the output of the tide-table lookup. It puts the ID under the same key for both.

A Claude Managed Agents client has two separate reply events. `user.tool_confirmation` gives a permission decision, naming the call in `tool_use_id` with a `result` of `"allow"` or `"deny"`. `user.custom_tool_result` returns the output of the developer's own tool, naming the call in `custom_tool_use_id` with `content` and `is_error`. In both, the value is the `id` of the tool-use event (`call` below). With the async Python SDK's beta sessions API:

```python
sessions = AsyncAnthropic(max_retries=10).beta.sessions

decision = {"type": "user.tool_confirmation", "tool_use_id": call.id, "result": "allow"}
output = {
    "type": "user.custom_tool_result",
    "custom_tool_use_id": call.id,
    "content": [{"type": "text", "text": "High tide at 14:20"}],
    "is_error": False,
}
await sessions.events.send(session.id, events=[decision])
```

`output` is sent the same way. Permission policies on custom tools need `anthropic` 2.19.0 or later.